A mistyped model string that matches no rate limit group makes a per-model lookup of Claude organization limits fail with a 404 error. The ID or alias of any model available to the organization succeeds and yields the single entry holding it, so searching through all entries is unnecessary.

```python
import anthropic

client = anthropic.Anthropic()

for entry in client.organization.rate_limits.list(model="claude-opus-5-6"):
    for limit in entry.limits:
        print(f"{limit.type}: {limit.value}")
```

This Python SDK code uses the `model` query parameter of the Rate Limits API endpoint `/v1/organizations/rate_limits`.